# Questions and answers on operating Managed Agents from Python

These answers cover the Claude Managed Agents beta in the Python SDK, where resources sit under `client.beta`. TypeScript and Go differences are noted where they matter.

**Which methods manage an environment?** `client.beta.environments` has `create`, `retrieve`, `update`, `list`, `delete` and `archive`. Sessions, vaults and memory stores have the same six, and Go names them `New`, `Get`, `Update`, `List`, `Delete` and `Archive`.

**What is added for a self-hosted environment?** Environment work has its own nested group: `environments.work.poller`, `environments.work.stats` and `environments.work.stop`. These three names apply to self-hosted environments in Python and TypeScript.

**How is a deployment controlled?** Create one with `deployments.create` and change it with `update`. The methods `pause` and `unpause` form a pair, `run` runs it, and `archive` archives it.

**Where are a deployment's runs found?** They are a separate resource. Call `client.beta.deployment_runs.list` or `deployment_runs.retrieve`, and write `deploymentRuns` in place of `deployment_runs` when working in TypeScript.

**How does code send and read session events?** `sessions.events.send` submits events, `sessions.events.list` lists them, and `sessions.events.stream` streams them. Go developers should look for `Sessions.Events.StreamEvents`, because the method is not called `Stream` there.

**Do session threads have events too?** They do, through `sessions.threads.events.list` and `sessions.threads.events.stream`. The thread objects support `list`, `retrieve` and `archive`, and they cannot be deleted.